A C# developer at a parking-payments company is building a tool to clear Claude's data from Slack channels for garages that the company no longer runs. His design starts with the delete request, and a reviewer asks what should come before it.

In the Claude Tag API, a beta for Claude Enterprise organizations only, step one is to find the channel's `slch_` ID and turn Claude off there. The setting is `enabled`, spelled `Enabled` in the C# and Go SDKs, and it must be set to `false`. The API usually refuses a removal while Claude is on, which protects channels in use.

One exception applies. An organization with a restricted compliance configuration, such as zero data retention, only finds the ID: it can't change the setting, and removal works even while Claude is on. Either way, the removal can't be undone.